**`BetaClaudeTagSlackWorkspace`**

`BetaClaudeTagSlackWorkspace` is the object type that the beta Claude API endpoint Get Slack Workspace (`GET /v1/organizations/claude_tag/slack_workspaces/{id}`) returns. It stands for a Slack workspace that the organization has connected, either itself or through its Slack Enterprise Grid. The object carries the settings stored on the workspace. When the request uses the `include_inherited` query parameter, it carries the settings that apply in the workspace instead.